The clinical-trial-protocol skill in Anthropic's anthropics/healthcare repository gives Claude a template dose level table for protocol Section 6.2, Dose Modifications. It has four rows, each expressed as a share of the starting dose. Level 0 (Starting) is 100%, Level -1 is 75%, Level -2 is 50%, and Level -3 is Discontinue at 0%. The milligram amounts in the template, 200 mg, 150 mg and 100 mg, are placeholder examples to be replaced with the actual drug's doses.